**Q: Our inventory export has no unit column, but everything we stock is obviously counted in pieces. The claude-for-manufacturing consolidated dataset will just assume "each", won't it?**

No. The consolidated dataset contract (version 6) of the claude-for-manufacturing plugin, in the anthropics/claude-plugins-official repository, requires a `uom` column, the unit of measure, alongside any `qty`, and that unit is never inferred. Under rule 5 of the plugin's contract rules, differing units of measure are flagged and never silently summed into one total.

Money has a matching requirement. The `amount` column holds a standard cost, a purchase order cost or a sales price, and any `amount` must have a `currency` column beside it containing an ISO 4217 code.